**Connecting to a server in the MCP Inspector**

Getting a Model Context Protocol (MCP) server running and connected inside the MCP Inspector, the browser-based test tool of the Python MCP SDK, works differently depending on the inspector's version. Version 1 had the developer click "Connect" on the left side. With version 2, the one that `mcp dev` now launches, the developer finds the card for the server and turns on its switch.